A security review may ask that Claude Code users be kept to the organization's own plugins by removing the plugin command altogether. Managed settings currently offer no key for that. The closest an administrator can get is to limit the marketplace allowlist to the organization's marketplace, add managed `enabledPlugins` entries for each supplied plugin, and turn on `disableSideloadFlags`. Even with all three in place, the `/plugin` command itself remains available.